**I got "The delete was not run, and nothing was deleted." from the Compliance API. So my project is completely intact?**

Not necessarily: the statement covers only that one request. An earlier call for the same project might have removed some of its sessions, or might already have deleted the project.

The response is a 503 of type `overloaded_error`, with `deletion_not_run` in `error.details.error_code`. It means one of these deletes could not run:

```text
DELETE /v1/compliance/apps/projects/{project_id}
DELETE /v1/compliance/apps/chats/files/{claude_file_id}
```

It applies when the first targets a project in the new projects experience, or the second targets one of that project's files. The `x-should-retry` response header tells you whether to try again.